**Access from the Nordic, Baltic and Western European countries**

People in Sweden, Norway, Denmark, Finland and Iceland can use Anthropic's assistant, as can those in Estonia, Latvia and Lithuania. Access also covers the United Kingdom, Ireland, France, Germany, Switzerland, Austria, Belgium, the Netherlands and Luxembourg, plus the small states of Monaco and Liechtenstein. These countries are named in "Where can I access Claude?", the Claude Help Center article on where Claude is available.